**Q: We're migrating hosts. Can the old bootstrap server just return a new `bootstrapUrl` so Claude Desktop switches over?**

No. `bootstrapUrl` is labeled **MDM only** in the configuration reference, meaning Claude Desktop reads it from the device and ignores it in a response from the bootstrap server, your endpoint that returns user configuration. The same applies to `bootstrapOidc`, `bootstrapHeaders`, `bootstrapHeadersHelper`, `bootstrapEnabled`, and `trustBootstrapDelivery`.

These keys tell the app which server to use, how to sign in to it, and whether to trust it, so the server isn't allowed to change them. To migrate, update the bootstrap keys on each device, either with an MDM (mobile device management) profile or with a JSON file that users import.